**The TypeScript install command for the Claude Agent SDK ends in `@latest`. I need a similar suffix with pip, don't I?**

No suffix is needed, because pip installs the latest version by default. The Python Claude Agent SDK is published on PyPI as `claude-agent-sdk`, and the `/new-sdk-app` command in Anthropic's agent-sdk-dev plugin installs it with the bare package name:

```bash
pip install claude-agent-sdk
```

To confirm which version landed in your environment, run:

```bash
pip show claude-agent-sdk
```

That is the same check the command has Claude perform after installing the SDK for a Python project. The package's PyPI page is https://pypi.org/project/claude-agent-sdk/, which Claude can consult beforehand to find the latest version.